# Troubleshooting native compaction in the Claude API

Native compaction is a beta context edit in which the Claude API summarizes the earlier part of a conversation once the context reaches a trigger, a token threshold that you configure. These entries cover common points of confusion.

**Context keeps growing although compaction is configured.** Below the trigger, this is expected: context rises just as it would with no context management. In the Claude Cookbook's research-agent example (published March 20, 2026), the trigger was 180,000 tokens. The agent's first batch of file reads brought context to about 165K tokens and nothing was compacted. The second batch pushed it past 180,000, and compaction fired then. Compare the current context size with the trigger value before assuming a fault.

**You want compaction to fire on a short conversation.** The threshold has a minimum of 50K tokens, so a lower trigger is not an option. Firing is automatic once the configured threshold is reached.

**You are unsure which identifier goes where.** The hyphenated name is the beta, and the name with the underscore is the edit's `type` within the `edits` list of `context_management`. In Python:

```python
betas = ["compact-2026-01-12"]     # beta
edit_type = "compact_20260112"     # value of "type" in the edit
```

**Compaction fired and you need to build the next request.** Check that your message history includes the `compaction` content block from the response. With `block` as that content block, the serialized form is:

```python
{"type": "compaction", "content": block.content}
```

The API discards everything ahead of that block when it receives the next request.